**Turning off a skill that ships with Claude Code**

A developer with no use for `/batch`, `/loop`, `/code-review` or another skill bundled with Claude Code got a place to switch it off in the January 5, 2027 release. As of version 2.1.359, these bundled skills appeared together in one list where unwanted ones could be disabled. To reach that list, run `/plugin` and open the Built-in tab.